**A 20% rise in paid conversions and 20-30% less churn**

A 20-30% decrease in monthly customer churn and a 20% increase in users moving from free to paid are the two commercial results that an Anthropic case study records for one AI coding assistant. Both changes were seen after the product added Claude. The churn figure is given as a range and the conversion figure as a single number. The company reporting them is Tabnine.